`oncall-init` is the setup skill of the claude-tag-oncall plugin for Claude Tag. It is run once in each team's monitoring channel, the standing Slack channel where that team's alerts land. The skill guides the person through setup, checks which tools Claude can reach, learns how the team's oncall works, and adds the team's section to the one oncall memory that every channel reuses. A run appends its own team's part and never overwrites another team's.